# Worked example: leaving long work running in Claude Code 2.1.236

A developer on Linux has two Claude Code sessions open on one machine, plus a script that runs Claude Code in print/SDK mode. Several changes from version 2.1.236 of Anthropic's coding tool shape what happens while she is away.

**Session A has a goal.** She set it with `/goal`, and the goal is now parked behind long-running background work while the session sits idle. Session A does not wait for her to return. It checks in automatically after 30 minutes, with later check-ins at 1h and 2h.

**Session A runs in auto mode,** the permission mode in which a classifier reviews commands. Her allow rule for the `Monitor` tool is set aside while auto mode is active, so a Monitor command is reviewed just as a Bash command would be. Her repository sets `status.showUntrackedFiles=no`, but that setting can no longer trick auto mode's git status check into reporting a clean tree.

**Session B wants to know when A goes idle.** It uses `notify_when_idle` with cross-session `SendMessage`, the mechanism for messages between sessions. Session A sends a single notice the next time it goes idle, and B does no polling. The request is opt-in and one-shot, and it works on macOS and Linux.

**The script receives SIGTERM,** the termination signal. Its running commands are terminated and the process exits with code 143, as in earlier versions. It records no interrupted turn and no synthetic tool denials before exiting.